Low-priority emails can be taken out of an inbox without being deleted. The Claude marketplace listing for Superhuman Mail, an assistant for Gmail and Outlook email and calendars, describes a feature that works exactly that way: the messages leave the inbox, and none of them is deleted in the process. That feature is named Auto Archive.